Month end is three days away, and the finance lead at a small manufacturer has a long list: close the period, explain why spending ran off plan, check which invoices are overdue, tie out accounts, report on cash, and draft something for the board. All of the figures live in NetSuite.

NetSuite Finance Analyst, a plug-in in the Claude plugin marketplace, lists each of these jobs in its scope. Its listing covers financial reporting, period-close activities, and reviews of variance, aging, and reconciliation. It also covers cash reporting and board-ready financial narratives with clear next actions, which addresses the write-up for directors. All of this work runs on live NetSuite data. To use it, the company needs the NetSuite AI Connector Service, which the plug-in requires.